Token spend in a Managed Agents application can come from agents launched by a workflow that the main agent wrote itself. This is the dynamic workflows feature, and it affects the order of a cost review: read the agent-written workflow first, and edit the agent or the application's code only afterward. That inspection has its own price, because retrieving the workflow for reading takes a model call that is billed.